`RUNBOOK.md` and `ANSWER-KEY.md` are two documents in the support-desk example of Anthropic's single-agent-loop-kit. The first explains how to run the kit on this example. The second lists the verdict that each subagent was built to deserve. The example's README says to read `ANSWER-KEY.md` after the audit of the starting system, which is a router plus six subagents.